**Q: Comparing three ways to reach Claude: the direct API, Claude Platform on AWS, and the Anthropic-managed option on Google Cloud. How many retention policies do I have to learn?**

One. Claude Platform on AWS follows the same data retention policy as the first-party Claude API, and so does Claude Models on Google Cloud (Anthropic managed). Anthropic is the data processor on all three, so what you learn about retention on `api.anthropic.com` also describes the other two.

Watch the product names, because two similar-sounding offerings fall outside this group. On Amazon Bedrock and on Claude Models on Google Cloud (Google managed), the cloud provider is the data processor, and that platform's own retention and compliance policies describe the equivalent controls.